An automated job at a reseller registers each customer's encryption key with the Claude API. Tonight it failed for one customer with HTTP 400, and the on-call developer, Amara, can't find anything wrong with the key's ARN.

She should read `error.details.error_code` in the response body from `POST /v1/organizations/external_keys`, the endpoint that creates an external key config. The code `user_profile_not_found`, returned with status 400, means the request depends on a user profile that does not exist in the organization or is no longer active. A user profile represents one of your customers. The request either names it by ID or names a resource, such as an External Key, that is bound to it. Amara should check the `user_profile_id` the job sent and confirm the profile is active in this organization. Dropping the field is no fix, since a customer's key should never be created without it.